**A conversation during onboarding: life after customer API keys**

Two engineers work on a code-review product that adopted Linked billing, a feature of the Claude Platform OAuth Beta Service. The service is prerelease, can change, and might not be suitable for production use.

**New engineer:** How did we get customers off their own API keys?

**Lead:** For each one, we linked them and saved the `connection_id`. From then on we sent their requests as our operator service account, with `bill_to: "user_profile"` in `billing_policy`. Once that was running we deleted the stored key and told the customer it was gone.

**New engineer:** In the Claude Console, one profile's **Requests** figure keeps growing but **Your spend** stays flat. Is that a bug?

**Lead:** That is the expected picture on the User profiles page. The customer pays for those requests, so they count as requests on the profile and add nothing to our spend.

**New engineer:** Suppose a customer wants out. Do they contact us?

**Lead:** They don't have to. Any time they like, they can unlink our app at platform.claude.com/keys/linked-platforms, their Linked platforms page. Anthropic sends us no notice, so detecting it is our job.

**New engineer:** When do we look?

**Lead:** There are three possible moments. We can react to a refused request by finding the cause and checking whether the customer is still linked. We can check ahead of billing, when the customer starts something in our product that charges them, such as a review run. Or we can go through every customer on a schedule and keep our own record of who is linked current.

**New engineer:** Why not check constantly?

**Lead:** More frequent checks reveal an unlink sooner, and we pay for that in extra requests.